**I re-ran the Promptfoo eval from the Claude Cookbook summarization guide, and now the pass-rate code finds none of my columns. I assumed it would pick up the new models automatically. What went wrong?**

The model labels are hard-coded. The Python analysis in "Summarization with Claude" (August 7, 2024) builds each column name from a provider label and a prompt name, and skips any column that isn't in the DataFrame `df`:

```python
models = ["3.5 Sonnet", "3.0 Haiku"]
prompts = ["basic_summarize", "guided_legal_summary", "summarize_long_document"]

for model in models:
    for prompt in prompts:
        col = f"[{model}] prompts.py:{prompt}_result"
        if col in df.columns:
            pass_rate = (df[col] == "PASS").mean()
```

Those two labels match the checked-in recorded run. After a fresh Promptfoo run, replace them with the provider labels set in `evaluation/promptfooconfig.yaml`:

```python
models = ["Sonnet", "Haiku"]
```